`service_account_id` is the single path parameter of the Claude API's Get Service Account endpoint. It is a string holding the ID of the service account (a named non-human identity in the caller's organization) to retrieve:

```
GET /v1/organizations/service_accounts/{service_account_id}
```

The endpoint also accepts an `anthropic-version` header, an optional string with a value such as `2026-10-21`. Authentication is by OAuth access token with the `org:admin` scope; Admin API keys are not accepted.